When an agent executes a command inside a sandbox pod, something should stand between that command and the kernel of the Kubernetes node underneath. In self-hosted Claude Managed Agents, that job belongs to a sandboxed runtime. An operator choosing a runtime for a cluster whose nodes can support one should follow Anthropic's advice and pick either gVisor or Kata.